# How Claude Desktop chooses between standard and third-party mode

Claude Desktop can open in standard mode or in third-party mode, the deployment known as Claude Desktop on 3P, where managed configuration selects the inference backend. The key at the center of that choice is `inferenceProvider`, which the app labels "Inference provider". It is an enum, available since version 1.2581.0, and it does two jobs: it names the backend, and its presence activates third-party mode.

Eight values are valid:

- `gateway`
- `anthropic`
- `anthropicAws`
- `bedrock`
- `mantle`
- `vertex`
- `anthropicGoogleCloud`
- `foundry`

The mode in which the app starts depends on the state of this key.

**The key holds a valid value.** Claude Desktop opens in third-party mode, with one exception: a user who chose to sign in to Claude.ai at the login screen. An administrator can take that option away by setting `deploymentMode` to `3p` or by setting `disableDeploymentModeChooser`. Either key is enough.

**The key is unset.** Standard mode is the result, unless some other key asks for third-party mode. `bootstrapUrl` is one such key, so a machine without `inferenceProvider` can still start in third-party mode.

**The key holds a misspelt value.** Here the origin of the value decides the outcome. A typo in a machine-wide MDM (device management) profile still counts as a request for third-party mode, and that mode then shows a configuration error. The same typo in the local configuration file, or in Windows policy under `HKCU`, reads as though the key were unset. The rule for an unset key then applies, which means standard mode unless another key requests third-party mode.